Entries in the Python Agent SDK's `ResultMessage.model_usage` dict can be keyed by an alias or a provider-specific ID, which may not match the ID that the pricing lookup used. That pricing ID is stored in the entry, a `ModelUsage` TypedDict, under `canonicalModel`. The API provider behind the model, for example `bedrock`, `vertex`, `foundry`, `firstParty`, `anthropicAws`, `gateway` or `mantle`, is stored under `provider`. Either key can be missing from an entry.

```python
def pricing_ids(message):  # message is a ResultMessage
    for raw_name, entry in (message.model_usage or {}).items():
        print(raw_name, entry.get("canonicalModel"), entry.get("provider"))
```